# Design note: optional features that add Anthropic connections in Claude Desktop on 3P

A deployment of Claude Desktop on third-party (3P) can switch off its telemetry, update, catalog, and domain-check traffic and still gain new connections to Anthropic through optional features. Each such feature adds its connection when it is turned on, so the list of enabled features belongs in any network plan.

**Component downloads.** SSH remote sessions fetch their remote-session components from `downloads.claude.ai`. Python-based desktop extensions can lead the app to request programs they depend on, for example the `uv` package manager, from that same host. Setting `disableAutoUpdates` to `true` prevents those extension-related requests.

**Account and browsing features.** Sign in with Claude Console is the route to the Claude API when there is no static key or credential helper, and it adds a connection to Anthropic. Import from claude.ai connects only during the time a user signs in to claude.ai and fetches an export in the import wizard. The built-in browser connects for its site safety check.

**Connectors.** Anthropic hosts the service behind the remote Microsoft 365 connector, so the app reaches whatever host the entry's `url` gives, which is `microsoft365.mcp.claude.com` in the setup steps.

Slack differs from the rest, because the message to Anthropic comes from Slack. For users signed in through Anthropic's Slack app, including those on Slack's own plugin for Claude, a revoked sign-in or a workspace's removal of the app triggers a notice naming the user and the workspace. Entering your own Slack app's client ID in the connector's entry ahead of user sign-in avoids it.